A cookie banner covers the search field on a pet-adoption site, so the first step of a click, type, Enter sequence fails. The shelter-matching agent's code answers only the failed click, and the next request is rejected.

Every call to the browser use tool (`browser_toolset_20260801`) needs an answer, including calls that never ran. In a batch (several calls in one turn), the failed call carries the executor's own error text. Each later call is skipped and gets `is_error: true` with a fixed halt text, copied exactly. In Python:

```python
NOT_EXECUTED = "Not executed: an earlier action in this turn failed."

def halt_result(block):
    return {
        "type": "tool_result",
        "tool_use_id": block.id,
        "toolset_name": "browser",
        "content": NOT_EXECUTED,
        "is_error": True,
    }
```

Here the reply contains three results: one error describing the blocked click, then halt results for `type` and `key`.